**What's the worst case if an outsider gets one of our MCP tunnel connect tokens in Claude Enterprise? Trying to set a severity level.**

Rate it high: whoever copies a connect token could take requests that were meant for your MCP servers. An Owner or Primary Owner should start immediately on the tunnel's page, under **Organization settings > Tunnels** in claude.ai.

When only a connect token is exposed, the response has three parts. The Owner revokes the token, which disconnects each cluster or host using it until it gets a new one. Next, the engineer and the Owner check the tunnel's certificates and tokens for changes. Finally, the Owner creates new connect tokens and the engineer deploys them. Research preview tunnels and wider exposures have separate procedures, so check for those cases first.